A newsroom tool routes headline writing, copy editing and fact summaries to several Claude models, all behind the same 1,500-token style guide. The repeat-input discount shows up on some routes and never on others.

Claude API prompt caching only stores a prefix marked with `cache_control` when it meets the model's minimum length, and that minimum varies:

| Minimum | Models |
|---|---|
| 1024 tokens | Opus 4.8, Sonnet 5, Sonnet 4.6, Sonnet 4.5, Opus 4.1, Opus 4, Sonnet 4 |
| 2048 tokens | Opus 4.7, Mythos Preview, Haiku 3.5 |
| 4096 tokens | Opus 4.6, Opus 4.5, Haiku 4.5 |

A 1,500-token prefix therefore caches on Claude Sonnet 4.6 or Opus 4.8. On Opus 4.7 or Haiku 4.5 it falls short and is silently skipped, with `cache_creation_input_tokens: 0` and no error. The newsroom should check each route's model against its own row.